While scrolling through the data stored for claude.ai, a customer service manager finds three entries that begin with the same company name and end in a string of characters. He would like to know what each is for and how long it stays.

Those are Intercom's cookies. Intercom is a third party with three cookies on anthropic.com and claude.ai, and Anthropic writes the ending of each name as `#######`:

- `intercom-device-id-#######` serves functionality and security and lasts 9 months.
- `intercom-id-#######` serves support preferences and lasts 1 week.
- `intercom-session-#######` serves support preferences and lasts 1 week.

Only the device cookie lasts for months. Although they come from another company, Anthropic classes all three as necessary cookies, which provide the basic functionality of its Services and cannot be refused.